**Q: Am I right that "Push hard" in the Small Business plugin's boutique example features more than just the top seller?**

You are. In the retail boutique example for the content-strategy skill in Anthropic's Small Business plugin, "Push hard (next 30 days)" features the bestselling category, vintage leather jackets, and a category with rising sales momentum, 90s band tees. Each gets a "What to say" message, a recommended content angle and a timeline. For jackets, the message is "Built to last. Investment pieces with character.", the angle is a behind-the-scenes sourcing story with care and styling tips, and the timeline is "Start mid-April for May peak". For tees, the message is "Nostalgia + authenticity. No reproductions, all vintage.", the angle is a 1990s vs 2000s collector's guide, and they are featured weekly.